**Decision guide: surgery or retraining when adding data to an scVI reference**

Model surgery, the third workflow in the scArches guide of the scvi-tools skill (part of Anthropic's bio-research plugin), extends an existing scVI reference model with new query data. After its first two steps, freezing reference layers and preparing combined data, it asks you to pick an approach.

**Start with Option A, the recommended route.** The query is prepared against the reference, a model is created from the reference with `load_query_data`, and training runs with `max_epochs=200`.

```python
scvi.model.SCVI.prepare_query_anndata(adata_query, reference_model)
extended_model = scvi.model.SCVI.load_query_data(adata_query, reference_model)
extended_model.train(max_epochs=200)
```

**Consider Option B if the query is large.** A new model is trained on `adata_combined`, the merged reference and query cells, with their `dataset` label serving as the batch key. The guide's warning is that retraining "doesn't preserve reference exactly but may give better results".

```python
scvi.model.SCVI.setup_anndata(
    adata_combined,
    layer="counts",
    batch_key="dataset"
)
new_model = scvi.model.SCVI(adata_combined, n_latent=30)
new_model.train(max_epochs=200)
```

**If you want Option A's pattern as one call,** the guide's `map_query_to_reference` function uses the same pair of methods. It first copies the query, keeps only the genes in `reference_model.adata.var_names`, and stores counts in `layers["counts"]`. It then calls `prepare_query_anndata` and `load_query_data` on either the SCVI or the SCANVI class, held in `ModelClass`. Its fine-tuning call also passes a weight-decay setting that the Option A snippet omits:

```python
ModelClass.prepare_query_anndata(adata_query, reference_model)
query_model = ModelClass.load_query_data(adata_query, reference_model)
query_model.train(
    max_epochs=max_epochs,
    plan_kwargs={"weight_decay": 0.0}
)
```